Reversing the sort direction while still holding a cursor from an earlier response makes a Claude Managed Agents (beta) list call fail with HTTP 400. A cursor is the opaque value sent in the `page` query parameter, and it remembers whether the request that produced it sorted ascending or descending. Suppose a script fetches three pages with `desc` and then sends the third response's cursor with `asc`: that fourth call is rejected. The parameter responsible is `order`, available on endpoints that support sorting, and it has to keep one value for every request that reuses cursors from the same listing.